Token providers, Google credentials objects, and skipped authentication are SDK client options for Claude Models on Google Cloud (Anthropic managed), and none of them carries over to the command line. There, Application Default Credentials (ADC) are the only token source for this offering, and its requests are not directed to `ANTHROPIC_BASE_URL` or `--base-url`. These limits apply to the `ant` CLI.